**Q: My understanding was that programmatic tool calling just replays a fixed list of calls. I need logic, like "skip orders that already shipped, and check stock only for the rest." Is that out of scope?**

That is in scope. Programmatic tool calling (PTC) on the Claude API has Claude write a real script, run in the code execution container, and the script processes tool results with normal control flow: loops, filters and branches. For your case it can loop over the orders, filter out the shipped ones, and branch into a stock check for those that remain.

Tool results return to the script, so a long order list can be cut down in code before anything reaches Claude's context window.